`claude ultrareview` is a Claude Code subcommand for running ultrareview, the deeper cloud code review, from a script or a CI job. It waits for the review's findings and prints them to stdout.

```text
claude ultrareview
```

Ultrareview requires authentication with a claude.ai account, among other requirements, and isn't available on Amazon Bedrock, Google Cloud's Agent Platform, or Microsoft Foundry. In a session, the same kind of review starts with `/code-review ultra`.